**Q: Forms put their labels all over the place. Where should the typed text go in each layout, according to the research-agent pdf skill?**

For non-fillable PDFs, FORMS.md in the pdf skill of the research-agent demo (anthropics/claude-agent-sdk-demos) gives a rule for four example layouts:

- **Label inside a box:** the input area is to the right of the label and extends to the edge of the box.
- **Label before a line:** the input area is above the line and includes its entire width.
- **Label under a line:** the input area is again above the line, across its entire width. This layout is common for signature and date fields.
- **Label above a line:** the input area extends from the bottom of the label to the line, across the line's entire width.